**Q: I work with patent attorneys and wondered whether any patent software is listed as using Claude. I looked and couldn't think which category it would fall under.**

Look under Communications. Anthropic's "Powered by Claude" directory lists Solve Intelligence there, a provider of AI patent software for IP (intellectual property) teams and legal professionals. Its listing says over 400 IP teams across 6 continents use the software for patent application drafting, prosecution, claim charts and invention harvesting. The company also says its AI assistant generates first drafts of applications, crafts office action responses, analyzes prior art and streamlines invention capture.